Code that sorts Claude Enterprise members by standing has five cases to handle, and each person falls into exactly one. The single primary owner of the organization reads as `primary_owner`, and an organization owner reads as `owner`. Someone who can manage the membership appears as `membership_admin`. A person granted permissions through custom roles on their groups appears as `managed`, while a standard member is `user`. These five values are the organization roles that Admin API reads return.